One client of a Claude hosting layer on Amazon Bedrock uses it in two ways. The client is a website-builder company whose staff use Claude to write internal documentation, and it also embeds Claude in an editor that its own subscribers use. The hosting team had planned a single identity for all of this traffic.

That plan doesn't work with Enterprise Frontier Safeguards (EFS), which keeps retained prompts and responses in customer-controlled storage. An end customer who serves Claude to their own customers needs two user profiles, the records that identify an end customer to Anthropic, because only their internal use gets EFS. The hosting team therefore separates the staff traffic from the subscriber traffic. The staff requests name the client's Bedrock project and its linked profile, as every EFS request must, and the subscriber-facing traffic doesn't get EFS.